# Worked example: triggering `schema_enforcement_failed` in Python

Claude structured outputs rarely miss their schema, so code that handles the miss needs a deliberate test. Models later than Claude 5.5 can report the miss with the stop reason `schema_enforcement_failed`. To provoke it, send a short prompt and a raw JSON schema that nothing can satisfy. In the schema below, `"$ref": "#"` points back to the root, so every object must contain another one and no JSON can match.

```python
import json
import anthropic

client = anthropic.Anthropic()

response = client.messages.create(
    model="claude-opus-5-6",
    max_tokens=1024,
    messages=[{"role": "user", "content": "Fill in the object."}],
    output_config={
        "format": {
            "type": "json_schema",
            "schema": {
                "type": "object",
                "properties": {"next": {"$ref": "#"}},
                "required": ["next"],
                "additionalProperties": False,
            },
        }
    },
)

if response.stop_reason == "end_turn":
    texts = [block.text for block in response.content if block.type == "text"]
    print(json.loads(texts[-1]))
else:
    print(f"No usable output: {response.stop_reason}")
```

The final lines are the safe parsing pattern for the Python SDK: load the last `text` block only when `stop_reason` is `end_turn`, and otherwise report no usable output. This test exercises the `else` branch.

Keep `max_tokens` at 1,024 or higher, since a lower value can stop the request at that limit first. Java and PHP call the parameter `maxTokens`, and C# and Go call it `MaxTokens`.

The test has limits. Recursive schemas aren't supported in structured outputs. The API accepts this one, and it should be used for this test alone. Streamed or not, `content` is empty or holds only thinking, so truncated JSON and strict tool calls go untested. The request is billed like any other.